# Sizing scVI training to the dataset: large versus small

The scvi-tools skill in Anthropic's bio-research plugin, kept in the knowledge-work-plugins repository, includes a reference on integrating single-cell RNA-seq data. It uses scVI, an unsupervised model that learns a shared latent space in which batch effects are removed and biological variation is kept. Its training tips depend on the number of cells.

| Setting | More than 100k cells | Fewer than 10k cells |
|---|---|---|
| `max_epochs` | 100 | 400 |
| `batch_size` | 256 | 64 |
| Other training arguments | `train_size=0.9`, `early_stopping=True` | none given |
| Model arguments | none given | `n_latent=10`, `n_layers=1`, `dropout_rate=0.2` |

For large data the tips change only the training call: fewer epochs are needed, batches are larger, and less data goes to validation. For small data they also change the model, giving it a smaller latent space, a simpler architecture and more regularization.

The larger batch size has a counterweight in the reference's troubleshooting table. That table blames memory errors on too many cells and recommends reducing `batch_size` and using a GPU.

At either size, training is checked by plotting the training and validation ELBO curves that the model records in `model.history`:

```python
import matplotlib.pyplot as plt

fig, ax = plt.subplots()
ax.plot(model.history["elbo_train"], label="Train")
ax.plot(model.history["elbo_validation"], label="Validation")
ax.set_xlabel("Epoch")
ax.set_ylabel("ELBO")
ax.legend()
```

According to the reference, the two curves should show convergence without overfitting.